A product counsel at a growing company needs a draft fix for a policy this week, but the person who looked after that document has left and nobody has been assigned to it. He expects the request to be refused.

It isn't. The `/policy-redraft` skill of the regulatory-legal plugin, in Anthropic's claude-for-legal repository, tells Claude to produce the redraft even when the policy owner is missing from the configuration. The absence is recorded in the reviewer note at the top of the memo: "No policy owner is set for [policy] in `## Policy library`. Assign one with `/regulatory-legal:cold-start-interview --redo` so the approval path is routable."

To fix it, he runs the suggested command:

```
/regulatory-legal:cold-start-interview --redo
```